`infrastructure/lib/canopy-stack.ts` is the CDK stack file in the monorepo layout of the Canopy build plan, a specification in Anthropic's archived riv2025-long-horizon-coding-agent-demo repository. It defines API Gateway, Lambda, DynamoDB and S3/CloudFront, and `bin/canopy.ts` in the same workspace is the CDK app entry point. The `e2e/` workspace holds Playwright tests named `api.spec.ts` and `app.spec.ts`. At the monorepo root are `tsconfig.base.json`, a shared TypeScript config that is strict and set to ES2022, and two further files, `claude-progress.txt` and `tests.json`.